**Briefing: security measures in the Zoom plugin's OAuth guidance**

The Zoom plugin (`partner-built/zoom-plugin` in Anthropic's knowledge-work-plugins repository) has a REST API authentication guide whose advice on User OAuth 2.0 protects an integration at three points.

*The login redirect.* Zoom's `state` parameter is a random string used for CSRF protection. In the guide's Express.js example, written with `express`, `axios` and `crypto`, the `/auth/zoom` route produces it with `crypto.randomBytes(16).toString('hex')` and records it in `req.session.oauthState`. It then redirects to `https://zoom.us/oauth/authorize`, passing `state` together with `response_type=code`, `client_id` and `redirect_uri`. The callback route at `/auth/zoom/callback` refuses a mismatch before any code exchange happens:

```javascript
if (state !== req.session.oauthState) {
  return res.status(400).send('Invalid state');
}
```

*The permissions requested.* Scopes are the named permissions an app asks for, and the guide says to request only those the app needs and to add more incrementally as features grow. Its reasoning is that extra scopes raise user friction while a shorter list improves the chance of approval. The admin scopes, marked by an `:admin` suffix, cover broad ground: `user:read:admin` reads all users, `user:write:admin` manages all users, `meeting:read:admin` reads all meetings, and `account:read:admin` reads account settings.

*The tokens at rest.* Tokens should be encrypted before they are saved. Web apps should use cookies set with `httpOnly: true`, `secure: true`, `sameSite: 'strict'` and `maxAge: 3600000`. The guide warns against calls such as `localStorage.setItem('zoom_token', token)` and `console.log('Token:', accessToken)`, labeling both as bad.